The maintainer of a recipe-planning app keeps creating copies of her Claude agent, named "planner-2" and "planner-3", every time she rewrites the prompt. She fears that editing the original would overwrite the definition she has already tested.

Claude Managed Agents (beta) makes the copies unnecessary. An agent object is immutable per version: an update that changes the agent creates a new version, and the earlier version stays as it was. In the PHP SDK (1.0.0 or later) the new number appears on the update's result:

```php
$updatedAgent = $client->beta->agents->update(
    $agent->id,
    version: $agent->version,
    system: 'You plan weekly menus and list the ingredients.',
);
echo "New version: {$updatedAgent->version}\n";
```

She can keep a single agent ID. When starting a session, she names the version she wants with `agent: ['type' => 'agent', 'id' => $agent->id, 'version' => $agent->version]`.